**The memory subject in a marketplace deployment**

The memory subject, the party whose facts a memory holds, differs by agent in a marketplace deployment of the reference agents in Anthropic's anthropics/commerce-agents repository. For the merchant agent it is the operator's own business, keyed by that business's `merchant_id`. A shopper's facts are keyed by the shopper. The commerce-merchant-operations skill gives this as one of its marketplace rules.